A developer-tools lead keeps an inventory of what each add-on brings into his team's setup. For every one, he notes whether it contains anything that runs around tool calls, apart from the features people ask for by name.

For the Honeycomb plugin in the Claude plugin marketplace, the answer is yes. The plugin includes two hooks, each tied to a moment in a tool call:

- `PreToolUse` runs before a tool call.
- `PostToolUse` runs after a tool call.

Between them, the two hooks cover both sides of a call. In his inventory they go next to the plugin's other listed parts: six skills, the `/honeycomb-setup` command that sets up the Honeycomb MCP server connection for Claude Code, and the agents `honeycomb-investigator` and `instrumentation-advisor`.